A lawyer juggling several engagements wants each wage answer filed with the right one. Anthropic's wage-hour-qa skill (employment-legal plugin, anthropics/claude-for-legal) tells Claude to check `## Matter workspaces` in the practice-level CLAUDE.md. If `Enabled` is `✗`, the default for in-house users, Claude uses practice-level context.

If workspaces are enabled and no matter is active, Claude asks which matter applies. The lawyer says `practice-level` or runs:

```
/employment-legal:matter-workspace switch <slug>
```

Claude then loads that matter's `matter.md` for context and overrides, and writes outputs to:

```
~/.claude/plugins/config/claude-for-legal/employment-legal/matters/<matter-slug>/
```

It never reads another matter's files unless `Cross-matter context` is `on`.